A fine-tuning dataset for legal summarization with Claude is compiled from the problematic examples found earlier, the cases where Claude's summaries were inadequate. It should contain the original legal documents alongside your corrected summaries. Including both is what ensures that Claude learns the behavior you want. Fine-tuning, the training of Claude on such a custom dataset, is currently offered only through Amazon Bedrock.